**Matching notifications and setting hook time limits in Claude Code**

SDK developers who needed a hook timeout of their own choosing got that ability on November 14, 2025, when Claude Code 2.0.41 brought custom hook timeouts to the SDK. Earlier that week, on November 11, 2025, hooks that respond to notifications received values to match against. That change came in Claude Code 2.0.37, which added matcher values for the Notification hook events.